# Flash cards: what each network setting opens in Claude Managed Agents

These cards cover cloud environments with `limited` networking in Claude Managed Agents (beta). "Sandbox code" means code that the agent runs inside the environment. On Amazon Bedrock, some Managed Agents security settings are unavailable or have other defaults.

**Front:** Which setting names individual hosts, and what may sandbox code send to them?
**Back:** `allowed_hosts` (Java and PHP `allowedHosts`, C# and Go `AllowedHosts`). A listed host is open for any request, with Go's module services as the exception. The list should hold only what the agent needs, and that includes the host of each MCP server you operate or trust.

**Front:** Does `allow_package_managers` open only package registries?
**Back:** No. The package manager hosts also take in every repository and path on `github.com`, `gitlab.com` and `bitbucket.org`. Anyone can publish there, and sandbox code can upload files there. Keep it `false` unless the environment's `packages` setting lists packages. Java and PHP spell it `allowPackageManagers`, and C# and Go spell it `AllowPackageManagers`.

**Front:** How many hosts does `allow_mcp_servers` open to sandbox code?
**Back:** None, since the MCP connection is made from Anthropic's servers. The default is off, and it should stay off. Its other names are `allowMcpServers` (Java), `allowMCPServers` (PHP), `AllowMcpServers` (C#) and `AllowMCPServers` (Go).

**Front:** After both boolean settings are turned on, can web search or web fetch reach more sites?
**Back:** They cannot. Neither `allow_package_managers` nor `allow_mcp_servers` adds a host for those two tools.